This object came back from a successful structured outputs request, and it has no `notes` field although the input contained notes:

```json
{
  "name": "John Smith",
  "email": "john@example.com",
  "age": 35
}
```

The schema listed optional `notes` ahead of required `name` and `email`. On Claude 5.5 and earlier models, such as Claude Fable 5.2, and on Claude Mythos Preview, Claude follows the schema's listing order, can skip optional properties, and has no way back to a skipped one after writing something later. Once `name` was written, `notes` was out of reach. The behavior is called property ordering.